While reviewing a colleague's change to the Anthropic SDK for Python, Marta sees a class with three fields. Two have a short description under them and one does not, and she can't tell where the empty lines belong.

The whitespace rules in the CLAUDE.md file of the anthropic-sdk-python repository say that attribute docstrings, the `"""` strings placed under an attribute, decide the spacing. If any attribute in a class body has one, a blank line goes between every attribute, documented or not. If none has one, the attributes stay packed with no blank lines. The guide's example matches Marta's case:

```python
class RetryConfig(BaseModel):
    max_retries: int = DEFAULT_MAX_RETRIES
    """How many times a failed request is retried."""

    timeout: float | None = None

    retry_on: tuple[type[Exception], ...] = TRANSIENT_ERRORS
    """Errors worth retrying. Anything else is raised on the first failure."""
```

Here `timeout` has no docstring and is still set apart on both sides.